Priya, a platform engineer at a logistics firm, is scripting a cleanup of the accounts that her company's automated jobs use with Claude. Her script authenticates with an Admin API key, and she wants to know whether that credential will work.

It will not. In the Claude API's Organization endpoints, every service account endpoint requires an OAuth access token with the `org:admin` scope, and Admin API keys are not accepted. The rule covers the paths under `/v1/organizations/service_accounts` and the service account paths under `/v1/organizations/workspaces/{workspace_id}/service_accounts`.

The token can come from either of two places. One is a login command that requests the scope:

```
ant auth login --scope org:admin
```

The other is a workload identity federation (WIF) rule. Priya picks one of these and changes her script to authenticate with the resulting token instead of the key.